**I'm new to connecting tools to Claude. How do I log in to ShipHero MCP, and do I get a say in how much Claude is allowed to do?**

You log in with the credentials of your ShipHero account, and you do get a say. While you are authorizing ShipHero MCP, you pick one of two access levels: read-only or read-write. Write access is optional, and it is what allows actions such as creating orders, adjusting inventory or processing returns from Claude. If you only want Claude to check on things, such as tracking shipments or looking up inventory by SKU, read-only is the level to choose. Your ShipHero account must have API access enabled.